The Smarter Drafter MCP, a plugin in the Claude marketplace, has Claude do three things once a user describes the legal document they need. First, Claude identifies the right automation from the user's Smarter Drafter account. Next, it retrieves the full field schema, meaning the set of fields the document needs filled in. Then it asks only the questions required to complete it. This sequence is how the Smarter Drafter listing describes the workflow.